**`"error"` after a period of `"drop_block"`**

`"error"` is the `prefix_mismatch_behavior` value that makes the Claude API reject thinking blocks whose preceding content changed, while `"drop_block"` drops them so the request succeeds. Both go with the beta header `thinking-binding-controls-2026-08-01`. A conversation can return to the strict value after one cleanup: remove from its history the blocks that `"drop_block"` drops, and retain the thinking produced since. It passes after that, as long as nothing else has changed.

```json
{
  "thinking": {
    "type": "adaptive",
    "block_binding": {
      "prefix_mismatch_behavior": "error"
    }
  }
}
```